The Models overview and the API overview have similar names but different uses during a Claude model migration. The Models overview is the Claude Platform reference for performance comparisons between Claude models. The API overview is the reference for detailed specifications of the Claude API. Both are offered as help to developers moving from a previous Claude version to a model such as Claude Fable 5.2 or Claude Haiku 5.5.